**Roles cap what a Claude API service account's token can do**

What a workload can do as a Claude API service account is bounded by the roles of that account. A service account is a named non-human identity in an organization, and its org-level role is either `developer`, the default, or `admin`, chosen at creation through the beta endpoint `POST /v1/organizations/service_accounts`. The boundary holds even for a token that carries the `org:admin` scope, since that scope does not extend the token beyond what the roles permit.